Every database column in a bike-share support tool is named with underscores, and a new hire writing the Claude integration is about to name the request fields the same way. He asks which style the PHP client expects.

The Anthropic PHP SDK has a clear convention: the idiomatic form is array-shape syntax, meaning plain PHP associative arrays, with camelCase keys. The prompt cache marker on a system text block is therefore `cacheControl`:

```php
system: [
    ['type' => 'text', 'text' => $supportGuide, 'cacheControl' => ['type' => 'ephemeral']],
],
```

The thinking budget inside `thinking:` follows the same pattern and is spelled `budgetTokens`:

```php
thinking: ['type' => 'enabled', 'budgetTokens' => 2048],
```

That second form is for older Claude models only. It is deprecated on Opus 4.6 and Sonnet 4.6, and it returns a 400 on Opus 4.7+, Sonnet 5+ and Fable / Mythos 5/5.1/5.2.